The mgdb plugin, which gives Claude read-only access to a database of proteins from genomes and metagenomes, is in beta. Users sign in with their Claude account, and that account can be on a Free, Pro, Max, Ultra, Team or Enterprise plan. Use of mgdb is subject to hourly limits.